The write-spec skill, part of Anthropic's product-management plugin, calls for a product requirements document (PRD) with eight sections. In the order the skill lists them, they are Problem Statement, Goals, Non-Goals, User Stories, Requirements, Success Metrics, Open Questions and Timeline Considerations. Producing this structured PRD is the fourth step of the skill's workflow.